An associate at a large firm would like to gather answers before she sits down to configure a legal plugin, so she asks what it will want to know about who supervises her work. For the corporate-legal plugin in Anthropic's anthropics/claude-for-legal repository, that depends on the practice setting she picks in the cold-start interview, the setup skill run with `/corporate-legal:cold-start-interview`. As a midsize or large firm user, she is asked about her approval chain, billing thresholds and who signs off above her. An in-house user is asked about the escalation matrix, who the GC/CLO (general counsel or chief legal officer) is, and when something goes to the business. A government, legal aid or clinic user is asked about supervision structure and any restrictions on their practice. The setting is asked early so these questions branch correctly.